A customer success manager at a software vendor wonders whether a tool bought for one department can spread to others, making accounts harder to lose. Anthropic's case study on Tabnine, an AI coding assistant that uses Claude, describes that pattern. Customers first see the value in the context of coding. Once they do, they often expand usage into customer service and internal knowledge management, which makes Tabnine "stickier" within organizations. The word "often" matters: the case study describes a common path, not one every customer follows. For the manager, the useful detail is the order of events at Tabnine's customers, where coding came first and the non-engineering uses followed.